**Brand-compliance summary as an artifact**

A brand-compliance summary is a page that Claude publishes as an artifact so anyone can see exactly what a brand skill, such as the /on-brand command built in Claude Cowork, enforces today. A prompt for it:

```
Publish a one-page summary of what /on-brand enforces as an artifact for the whole company.
```

When the skill changes, ask Claude again so that the summary shows the latest guidelines.